**`bun` and `deno` in plugin commands**

`bun` and `deno` can download whatever a file imports when they run it. For that reason the Claude plugin directory's scan flags a command in a plugin's hook, skill `` !`…` `` line, or script that runs a file with either one. For an organization with Verified status, the scan refuses a new plugin containing such a command, or an update that adds one, under **Installs code in a way the directory can’t check**. Switch the command to `bun --no-install` or to `node`.